**Why an nf-core run begins with an environment check**

An nf-core pipeline will fail on a machine whose environment does not pass its checks, so the environment is tested up front:

```bash
python scripts/check_environment.py
```

A failed critical check stops the workflow. Claude is directed to give the user instructions for fixing it and to hold off on further steps until every check passes. Users on HPC or Singularity are pointed to `references/troubleshooting.md`. This gate is Step 1 of `nextflow-development`, a skill in the Bio-Research plugin in Anthropic's knowledge-work-plugins repository.